**What falls under "product information" in Anthropic's car insurance chatbot example, and is there a catch?**

That task has four parts for Claude: providing information about electric vehicle coverage, answering questions on unique electric vehicle insurance needs, answering follow-ups about the quote or insurance details, and offering links to sources when appropriate.

The catch concerns the coverage information. Claude must have the necessary information in its context to provide it. This might imply that you need a RAG (retrieval-augmented generation) integration, which retrieves relevant material and supplies it to Claude. Anthropic's customer support agent guide says "might," so RAG is a possibility to assess, while having the information in context is the firm requirement.